**Porting an agent from OpenAI's SDK to Anthropic's**

A team with an agent built on the OpenAI Agents SDK that wants to switch to the Claude Agent SDK needs to know how the building blocks of one correspond to the other. The steps for upgrading from the Claude Code SDK do not cover that case. A separate resource does: one worked example carries every OpenAI Agents SDK primitive over to the Claude Agent SDK, and it is called the OpenAI Agents SDK migration recipe.